The `message` field of the Claude API's spend-cap error, an HTTP 429 returned once an organization reaches its tier's monthly spend cap, has three parts. It opens with "You have reached your API usage limits", explains that the monthly API usage threshold based on the organization's API tier was crossed, and closes with the time access returns:

```json
"message": "You have reached your API usage limits: your organization has crossed its monthly API usage threshold, set based on your organization's API tier. You will regain access on 2026-09-01 at 00:00 UTC."
```